**Give me the map: which platform and API combinations offer Claude data residency?**

There are five combinations across three platforms, all with the status Available. Data residency is the set of controls over where Claude inference runs and where data is stored.

- **Claude API:** Messages API and Claude Managed Agents.
- **Claude Platform on AWS:** Messages API and Claude Managed Agents. Workspace geo, the location of stored data, is not configurable there.
- **Claude Models on Google Cloud (Anthropic managed):** Messages API only. Neither workspace geo nor the workspace's inference geo settings can be configured.

Support is limited to select models, and each platform has its own list. The Claude API has 18 models, Anthropic-managed Google Cloud has 17, and Claude Platform on AWS has 14, so check your model as well as your platform.